**Worked example: from a sector screen to a coverage report with the Equity Research plugin**

Equity Research is a plugin in the Claude plugin marketplace (claude.com/marketplace/plugins/equity-research) that provides tools for earnings analysis, initiating coverage reports, and research workflows. Suppose an analyst has added it to Claude and wants first to look for candidates and then to write up a company. Two of the listing's example prompts show how those requests are worded.

**Step 1: look for ideas.** The analyst begins with the use called Idea Generation and enters the listing's example:

"Screen for high-conviction investment ideas in the enterprise software sector"

The prompt has three parts: the action is to screen, the target is high-conviction investment ideas, and the scope is the enterprise software sector.

**Step 2: draft a report.** For a write-up on one company, the analyst turns to the use called Initiating Coverage. An initiating coverage report is an analyst's first report on a company. The listing's example uses Shopify:

"Draft an initiating coverage report for Shopify with a bull/bear framework"

This prompt specifies the document type, the company, and the structure. A bull/bear framework presents the positive case and the negative case together.

The listing presents these prompts as separate examples, so the two-step order here is an illustration, and Shopify is not given as a result of the screen.